A developer inherits an older report summarizer with two model settings, Claude Opus 4.1 and Claude Opus 4.5. Both models still appear in the list of prompt caching minimums (1,024 tokens for Claude Opus 4.1 and 4,096 for Claude Opus 4.5), so he assumes both remain fully current wherever he deploys.

A listed minimum cacheable length doesn't show a model's lifecycle status. On the Claude API and the other Anthropic-operated platforms, Claude Opus 4.5 is deprecated and Claude Opus 4.1 is retired. Claude Models on Google Cloud (Google managed) and Amazon Bedrock set their own retirement schedules, so the status on Anthropic-operated platforms doesn't settle the question there. His first step is to identify which platform the summarizer calls. On the Claude API he should replace the retired Claude Opus 4.1 setting, and on Amazon Bedrock or Google-managed Google Cloud he should check that provider's schedule.